A **Configure** button shown with Enterprise Frontier Safeguards on the Claude Console's Programs page (https://platform.claude.com/settings/programs) tells you that your organization has access to this beta. You need that access before you set up an Amazon S3 bucket as customer-owned storage for a workspace's Sealed Safety Data. Someone also has to fetch the setup file and connect the bucket in the Claude Console, and that person must be an Organization Admin.